**Q: I have an ask rule that covers recursive deletes. So in Claude Code's auto mode I always get that rule's prompt first, right?**

Not always, since Claude Code 2.1.352. That release changed auto mode to block a recursive delete that its safety check flags, even if an ask rule covers the command. This applies where you can allow a blocked command.

The order in that case is: the safety check flags the recursive delete, auto mode blocks it, and you decide whether to allow a retry. Your ask rule, the kind of permission rule that prompts you before a command runs, still comes into play. Its prompt opens once you allow the retry.